**How to trigger a repository skill and watch it run (Python)**

These steps use the Anthropic Python SDK with the Claude Managed Agents beta. They assume a `client`, an `anthropic_cloud` environment `env`, and a `session` for an agent on `claude-sonnet-5-5` that mounts the GitHub repository `anthropics/claude-cookbooks`. That repository ships a skill, a folder of task instructions named `cookbook-audit`, under `.claude/skills/`.

1. Send a `user.message` event that asks for the outcome. Leave the skill's name out: the model compares the request with each skill's description and routes on intent, so asking for an audit is enough to bring in `cookbook-audit`.

```python
BETAS = ["managed-agents-2026-04-01"]

client.beta.sessions.events.send(
    session.id,
    events=[
        {
            "type": "user.message",
            "content": [
                {
                    "type": "text",
                    "text": "Do a notebook audit of "
                    "managed_agents/CMA_iterate_fix_failing_tests.ipynb "
                    "against the cookbook style guide, and give me the score.",
                }
            ],
        }
    ],
    betas=BETAS,
)
```

2. Open the event stream and handle three event types. `agent.tool_use` carries the tool's `name` and an `input` holding a `file_path` or a `command`. `agent.message` carries text blocks in `content`. `session.status_idle` carries the stop reason and is the signal to leave the loop.

```python
with client.beta.sessions.events.stream(session.id, betas=BETAS) as stream:
    for ev in stream:
        if ev.type == "agent.tool_use":
            target = ev.input.get("file_path") or ev.input.get("command") or ""
            print(f"[{ev.name}] {str(target)[:100]}")
        elif ev.type == "agent.message":
            print("".join(b.text for b in ev.content if b.type == "text"), end="")
        elif ev.type == "session.status_idle":
            print(f"\n[idle] stop_reason={ev.stop_reason.type}")
            break
```

3. When the work is finished, wait until the session is idle. Then archive the session, followed by the environment.

```python
client.beta.sessions.archive(session.id, betas=BETAS)
client.beta.environments.archive(env.id, betas=BETAS)
```